**Our warehouse is Snowflake and our sales team lives in Salesforce. Can Claude Dashboards work with those, or does it only support one vendor?**

Both are covered. Claude Dashboards, which Anthropic announced in beta on October 8, 2026, connects to a data platform, and Snowflake is one of the examples Anthropic named, together with Amazon Redshift, BigQuery, ClickHouse, and Databricks. Beyond the data platform, it also works with your other connectors, and Salesforce is the example Anthropic gave for those. Once the data is connected, you ask your question in plain language and Claude builds the dashboard.